A build engineer runs nightly `claude -p` jobs, and her colleagues use Claude Code interactively. After an outage she has hundreds of API error records and no idea which sessions carried on and which simply froze.

Claude Code's OpenTelemetry events can separate the two by showing whether a completed request followed the `api_error` event. First, group the events by `session.id`. Then mark a session as recovered when its main conversation has a later `api_request` event that carries no `request_status`. Sessions without such an event are the stalled ones.

The main conversation is identified by `query_source`, and the value depends on how the session ran. In an interactive terminal session it starts with `repl_main_thread`, so she needs a prefix match. In a `claude -p` session or an Agent SDK session it equals `sdk`. Her query should check both forms, because her fleet contains both kinds of sessions.